Below the options in his Claude Code plugin's settings file, a test engineer has typed a paragraph of instructions. His hook script has to pick up that paragraph alone, leaving the options above it behind.

In a `.local.md` settings file, this part is the markdown body: the content after the second `---`, which closes the YAML frontmatter. The plugin-settings skill in the plugin-dev toolkit (anthropics/claude-plugins-official) extracts the body with `awk`:

```bash
BODY=$(awk '/^---$/{i++; next} i>=2' "$FILE")
```

With `$FILE` set to the settings file's path, the command counts each `---` line and skips it, then prints lines once the count has reached two. The body can hold task descriptions, additional instructions, prompts to feed back to Claude, or notes. The skill's ralph-loop example has a hook that reads the body as the prompt to feed back.